**Who can link** is a setting on a Linked billing app (Claude Platform OAuth, beta). Until the app is live, it reads **Test users only** and you can't change it. Only people on the app's **Test users** list can link their organizations, and each app has its own list. The approval page refuses anyone else, and if that person goes back to your app, the app receives `access_denied`.